**Why a zoom tool for Claude holds two copies of every image**

Cropping for fine detail needs full-resolution pixels, while the coordinates that Claude sends refer to the image it was shown. One file cannot always serve both roles, so the Python zoom-tool pattern in the Claude Cookbook stores each image twice. The pre-resized copy is sent to Claude and fixes the coordinate space; the full-resolution copy supplies the crop. The resized copies come from the notebook's `prepare_image()` helper:

```python
views = [prepare_image(image) for image in originals]
```

Because `zoom` is defined inside `ask_with_zoom_tool()`, it captures both lists as a closure, under the names `originals` and `views`.